**Uniform collections versus mixed collections**

If every document feeding a Retrieval Augmented Generation (RAG) system for Claude on Google Cloud's Vertex AI is organized the same way, splitting along that organization yields the cleanest pieces, and the strategy to choose is structure-based chunking. When the documents are of mixed types, building each piece from a group of sentences often works well instead, and that strategy is called sentence-based chunking.